**Why does the Claude in Chrome extension ask for a "downloads" permission? I thought it just read pages and clicked things.**

It does more than read and click. Claude in Chrome, the browser extension that lets Claude work on websites alongside you, can also handle files. The `downloads` permission lets Claude download files from websites and open them when you ask it to save or work with files as part of an automated workflow. If you tell Claude to save a report from a site partway through a task, this permission makes that step possible. It is on the list of permissions you need to grant to install and use the extension, which is available on Pro, Max, Ultra, Team, and Enterprise plans.